An agent built on the beta tool runner in Anthropic's Ruby SDK needs its own turn counter when it denies Claude's tool calls from the loop. The runner's `max_iterations` limit skips any turn that your code takes over. The take-over itself works: the tool function does not run once you supply the assistant message and a `tool_result` for every call. It is done from within `each_message`, using `feed_messages`:

```ruby
runner.feed_messages({ role: "assistant", content: message.content }, { role: "user", content: tool_results })
```